**Already agreed to ZDR terms once? Ask before agreeing again**

A company that signed up to zero data retention (ZDR) terms with Anthropic in the past should check with its account team before an admin accepts anything new. The same goes for a company on Claude Platform whose offerings are all non-promptable. In both situations, the company might not need the **Platform Zero Data Retention terms**, which otherwise unlock the eligibility list for checking customers.